**freee plugin: the `freee_api_` tools**

The freee plugin for Claude, which connects freee's products to Claude, includes six tools whose names begin with the prefix `freee_api_`:

```
freee_api_get
freee_api_post
freee_api_put
freee_api_patch
freee_api_delete
freee_api_list_paths
```

The plugin's Claude marketplace listing shows these tools by name under its Tools heading, without individual descriptions. They form the largest group sharing a common prefix among the plugin's 13 listed tools, alongside seven others such as `freee_auth_status` and `freee_list_companies`.